New hires on a toy manufacturer's platform team keep asking how a designer's question to Claude ends up at the parts catalog server inside the company network. The onboarding notes need a clear sequence.

For an MCP tunnel in Claude Enterprise, the data makes three hops:

1. **Member's app to Anthropic.** Tool arguments and results travel through Anthropic's content delivery network (CDN), like any other Claude request or response.
2. **Anthropic to your proxy.** The request crosses the CDN and arrives at the proxy over the connection held by the tunnel client, an outbound TLS connection authenticated with a connect token.
3. **Proxy to MCP server.** The proxy decrypts the request and forwards it along a route to the catalog server.

The notes should mark that the CDN appears on two hops, and that an `http://` route leaves the third hop unencrypted.